**Choosing between Claude's two web tools by data eligibility**

*My notes say that `web_search` and `web_fetch` are both cleared for everything. Are those notes still right?*

They are wrong on two points. First, the tools differ on `/v1/messages`. Web search, which returns real-time results in the API response, is eligible for zero data retention (ZDR) and for HIPAA readiness. Web fetch is eligible for ZDR only.

Second, the tool version matters. From `web_search_20260209` onward, search is ineligible for Legacy ZDR, Enterprise Frontier Safeguards ZDR (beta) and HIPAA readiness by default. From `web_fetch_20260209` onward, fetch is ineligible for both kinds of ZDR by default. The cause in each case is dynamic filtering, which you disable on the tool:

```json
"allowed_callers": ["direct"]
```

That setting doesn't make web fetch HIPAA eligible.